An application sometimes needs to learn from code what Claude Haiku 4.5 can do and what limits apply to it, for example in a tool that displays model details to its users. Claude Platform supports querying those limits and capabilities programmatically, and the interface to use for it is the Models API.